**I own a Claude Team plan org and can't find the Member analytics switch a colleague mentioned. Where is it?**

You won't find it on a Team plan. The Member analytics toggle exists only for Claude Enterprise organizations on usage-based billing. Team plan organizations don't get it, and neither do Enterprise organizations that are seat-based.

Where it is available, the toggle decides whether members can see the hourly view and the usage breakdowns on their own Settings > Usage page. It is a single setting for the entire organization, so turning it on or off changes what all members see, not just selected people.